`.errorType()` is the Java SDK's method for getting the Claude API error type string, a value such as `"rate_limit_error"`, from a failed request. The name is particular to Java. Go uses a method as well, but it is called `.Type()`. Python, TypeScript, Ruby and PHP all use `.type`. Each accessor returns the same kind of API error type name, so errors can be classified by type instead of by status code in any of these six SDKs.